If something isn't working in Claude for Government, the help desk may request a diagnostic file. The user creates it in Claude Desktop and should look over its contents before attaching it to a ticket, so that they know what they are sharing. To produce it, open **Help** (found in the application menu, ☰, on Windows and Linux), choose **Troubleshooting**, select **Generate Diagnostic Report**, and click **Export to file**.